# What the Claude apps gateway remembers about spend

Spend limits in the Claude apps gateway rest on six tables: `spend`, `spend_limits`, `admin_audit`, `principal_emails`, `principal_groups` and `pooled_spend`. A sweep runs every hour and enforces the retention windows. The two `principal_` tables hold identity data. The other four hold counters, configuration and history.

**Counters.** The `spend` table tracks each principal, meaning each developer known to the gateway, with period-to-date counters in cents. Its retention follows `admin.spend_retention_months`, which defaults to 13. A second counter table, `pooled_spend`, exists from gateway v2.1.316. A pooled budget gives a whole group one monthly budget, unlike a group cap, which is a per-seat default that each member inherits. The `pooled_spend` table records each group's monthly spend against that budget, also in cents. It shares the `admin.spend_retention_months` setting, so the default of 13 months covers both counter tables.

**Configuration.** The caps and pooled budgets themselves are stored in `spend_limits`. This table is the exception among the six because it has no time window. A cap or a pooled budget stays until it is deleted via the API.

**History.** The `admin_audit` table holds the mutation trail, the record of who changed which cap. The admin API's `/audit` endpoint returns that trail newest-first, with before and after snapshots. Retention here is measured in days through `admin.audit_retention_days`, and the default is 365.

With default settings, then, a cap can outlive the audit record of its own creation: the trail ages out after 365 days, while the row in `spend_limits` remains.